**How to prepare the clauses and supplier list for a quote request**

These steps follow the quality-clauses.md reference file of the supplier-quote-request skill, part of the Claude for Manufacturing plugin. Quality clauses are the requirements a supplier has to meet before it is allowed to ship a part.

1. Put the clauses in the request. Leaving them for the purchase order is too late, because they are part of the price and a supplier bidding without them is bidding on a different job.

2. Use the clause list at its current revision. Bids made against a superseded list are not valid, exactly as bids made against a superseded drawing are not valid. The skill warns that the clause error is far less likely to be caught, since nobody reads the clause list twice.

3. Check whether the requirements differ by customer program. One customer may flow down AS9100 plus a level-3 PPAP (the automotive production-part approval package), while another accepts the same part number under ISO 9001 with a certificate of conformance. Show the buyer the difference, leave the decision to the buyer, and never merge the sets.

4. Build the candidate list. Take the existing qualified suppliers for the commodity from the vendor records in the plant's ERP system, and add the current supplier for comparison.

5. Keep an implicated supplier visible. If a supplier-caused flag triggered the request, that supplier remains on the list and is clearly marked. The buyer needs the incumbent's price beside those of the alternates, and sometimes the answer is a corrective action with the incumbent instead of a switch.